**Seeing whom a member has shared a Plugin with**

A member who owns a Plugin can share it with a single member, with an RBAC Group, or with everyone in the organization. To review those grants, the Claude API provides `GET /v1/organizations/plugins/{plugin_id}/shares`, which orders them so that the latest grant comes first. The name of this endpoint is List Plugin Shares.